After a teammate swapped the model behind one helper agent, a furniture-design tool can no longer start its capped jobs. Every attempt returns a 400 error saying that no list price is available for the model, although the main agent hasn't changed.

A session budget in Claude Managed Agents (beta) is enforced by pricing consumption at public list rates, so it can only track what the platform is able to price. Creating a budgeted session is rejected when a model with no public list price appears in any of three places:

* the session's own agent
* any agent in the `predefined_agents` list of `subagents` or `workflows`
* the advisor set in the agent's multiagent configuration

The developer should check all three, since a helper or the advisor is enough to trigger the rejection. Once each of them uses a model with a public list price, this error no longer applies to the create request.